**My plan as a beginner is to hand Claude my entire analysis pipeline on day one. Why would I start any smaller?**

The lesson "Break a workflow down into steps," part of Claude Academy's AI Fluency for Scientists (beta) course, recommends the opposite order for people getting started with AI. Begin with small, well-defined steps, and build up to more ambitious goals as your skills develop. There is a practical reason as well: a single step is easier to quality-check than a long and complex workflow. Handing over a whole workflow does come later in the same course, in the part on working agentically.